**How should an early-stage MCP extension evolve?**

Adding a new optional field, or a capability flag in the settings object, is the preferred (SHOULD) way to change an extension that has not reached Stable. Breaking changes remain possible, and when one lands the identifier stays the same. A matching identifier is therefore no guarantee that two revisions are compatible. These are the identifier and compatibility rules that SEP-3392 (Extension Lifecycle, created 2026-09-25) sets for Model Context Protocol extensions in the Experimental and Beta stages.